**Why Anthropic limits what it hands to governments**

Trust and transparency are the values that Anthropic calls paramount when it explains how it responds to a government asking for data about the people who use its services. Requiring valid legal process, checking each request, and giving users notice where possible are all presented as consequences of those two values. Together they make up Anthropic's policy for handling governmental requests for user information.